After IT cleaned up his laptop, Arjun signed in from Claude Code and saw `Signed in to the organization`, along with:

```text
The organization's settings won't apply on this computer, because the computer's own managed settings take priority.
```

His personal API key stopped working too. His company is moving from managed settings to the Enterprise Admin Console, and the removal on his machine was incomplete. One managed setting left behind is enough for the computer to keep ignoring the console, and the developer's own Claude login or API key can also stop working.

IT needs to remove all of it: `managed-settings.json` and any drop-in files, the MDM profile, or the registry policy for Claude Code. Until that is finished, Arjun can get his own credentials working again by running `claude auth logout`.